**Can I pass the wait tool to the SDK's tool runner and let it handle slow tools?**

*I already use the tool runner in the Anthropic SDK. I added `{ "type": "wait_20261101", "name": "wait" }` to my tools, and Claude got back `Error: Tool 'wait' not found`. What did I misconfigure?*

Nothing is misconfigured: the SDK's tool runner doesn't support async tools, the Messages API feature where you answer a slow tool call right away and deliver its outcome later. The runner treats a wait call as a call to an unknown tool and replies with that error. There is a second obstacle, because a tool function can't return a running result, meaning a `tool_result` block with `status: "running"`. Write the tool loop yourself and call the Messages API directly.